**"Couldn't load Slack scopes" banner in Claude Tag admin settings**

"Couldn't load Slack scopes. Reload the page to try again." is a banner in the Claude Tag admin settings at `claude.ai/admin-settings/claude-tag`. It can appear on the **Slack** page or on a workspace or channel page, each opened from the **Channels** tab under **Claude's access**. The banner means the request that loads your scope list from Claude's backend failed. It isn't a Slack permissions problem, and your configuration is intact. On the **Claude's access** tabs themselves, the same failure reads "Couldn't load Claude's access. Try again." with a **Retry** button.